`demo_compact` is the Claude Cookbook's sample Python function for compaction, meaning the replacement of a long conversation with a summary (published March 20, 2026). It produces the summary with one `client.messages.create` call that sets `max_tokens=1024`. The user prompt gives a short instruction and then encloses the rendered plain-text conversation, `transcript`, in `<transcript>` tags.

```python
resp = client.messages.create(
    model=model,
    max_tokens=1024,
    messages=[
        {
            "role": "user",
            "content": (
                "Summarize the following agent transcript, preserving key "
                "decisions, facts learned, and open threads. Be concise.\n\n"
                f"<transcript>\n{transcript}\n</transcript>"
            ),
        }
    ],
)
```